**`github_repository_id` is null on a `claude_code_approvals_org_policy_updated` activity. I take it the Claude Approvals policy was removed?**

A null there means something else. In the Claude Compliance API activity feed (`GET /v1/compliance/activities`), this activity records an admin changing the Claude Approvals policy setting for one GitHub organization. `github_repository_id` is the numeric GitHub ID of the repository that holds the policy after the update, and it is null when the policy lives in the GitHub organization's own `claude-config`. Whether the policy applies after the update is reported by `enabled`. An entry like the one below describes a policy that applies and is held in the GitHub organization's `claude-config`:

```json
{
  "type": "claude_code_approvals_org_policy_updated",
  "enabled": true,
  "github_repository_id": null
}
```